# Federation Issuers in the Claude API

The Claude API has a group of organization endpoints for managing federation issuers, which belong to workload identity federation (WIF). All of them sit under one base path, `/v1/organizations/federation_issuers`, and together they offer five operations: creating an issuer, listing issuers, getting a single issuer, updating an issuer and archiving an issuer.

## Authorization

The five operations share one credential rule. Each request must carry an OAuth access token that has the `org:admin` scope. Admin API keys are not accepted, and this holds for the two read operations (list and get) just as it does for create, update and archive.

A token with the right scope comes from one of two places. The first is the login command, run with the scope named explicitly:

```
ant auth login --scope org:admin
```

The second is a workload identity federation rule.

## Signing keys and polling

Anthropic fetches each issuer's signing keys periodically, in the background. This automatic process is called JWKS polling, after the JSON Web Key Set (JWKS) endpoint involved. Its state is represented by an object named `FederationIssuerPollStatus`, described as the "Status of automatic JWKS polling for a federation issuer." The object's fields summarize the most recent fetches, so that the health of the JWKS endpoint can be monitored.